**Two ways to add detail to a thin prompt**

A team lead named Priya reviews a colleague's prompt that asks Claude to draft customer onboarding emails. She knows it is too thin, but "add more detail" is not feedback he can act on.

Claude Academy's Claude with Amazon Bedrock course names two main approaches to being specific with Claude, and Priya can suggest either. Quality guidelines are a list of qualities the output should have. Process steps are specific steps for the model to follow. The two are not exclusive, and professional applications often use both together. A revised prompt could combine them:

```
Draft an onboarding email for a new customer.

Steps:
1. List what the customer needs in week one
2. Pick the three most important items
3. Draft the email around them

Guidelines:
1. Keep under 200 words
2. Include one clear next action
```